**Q: Are Claude Code's checkpoints just git commits under the hood? And do I lose them once I close the session and come back later?**

No on both counts. Checkpoints, the snapshots Claude Code takes of files that Claude edits so you can restore them, are a mechanism separate from git. They also stay available when you resume a conversation. You can reopen a session like this:

```bash
claude --resume
```

`claude --continue` resumes a session as well. After resuming, you can still press `Esc` twice to rewind to a previous state, or ask Claude to undo. The usual limits remain: checkpoints cover only file changes, and a restore skips symlinked and hard-linked files.